# How ID tokens are signed and matched to keys

Every ID token issued by signing in with Claude, a Beta Service, is a JWT with a signature. An app must validate the token before it relies on the claims inside, such as `iss` (`https://identity.anthropic.com/users`), `aud` (the app's client ID) and `exp` (10 minutes after issue).

Two signing algorithms exist. ES256 is the default, and RS256 applies once a developer switches the app to it in the Claude Console. The discovery document, at `https://identity.anthropic.com/users/.well-known/openid-configuration`, names both under `id_token_signing_alg_values_supported`. That list describes the service as a whole, not one app. A given app accepts only the algorithm that it is set to, and a switch in progress is the sole exception.

Signing keys are published as a key set at the discovery document's `jwks_uri`, and apps fetch them from there instead of hardcoding them. The set contains two families: P-256 elliptic curve keys serve ES256, and RSA keys serve RS256. Every key carries a `kid` and an `alg`. The header of an ID token repeats those two values for the key that signed it, as in this header excerpt with a placeholder `kid`:

```json
{
  "alg": "ES256",
  "kid": "<kid of the signing key>"
}
```

The app uses this pair to pick the matching key out of the set.

The algorithm belongs to the app's current setting, not to the original sign-in. Suppose a person signed in while the app used ES256, and the developer later moved to RS256. Once the switch has taken effect, the next refresh for that person returns an ID token signed with RS256.